Trimming old messages, reshuffling history, stripping a block from an assistant turn, or swapping the system prompt or tool list mid-conversation are all reasons to test hand-built request code before leaving Claude Fable 5.1 or Claude Mythos 5.1. Safe code does the opposite: `system` and `tools` never vary within a conversation, `messages` only grows, and assistant turns go back unmodified with every block in sequence. These habits satisfy the test that Claude Fable 5.2 and Claude Mythos 5.2 apply to everything preceding a thinking block, where failure means a 400 error. That test is the prefix check.